**Q: I want to log which address Claude is about to load while streaming from the Messages API. Which event carries it?**

A: Read it from a `content_block_delta` event. When Claude decides to use the web fetch tool, the stream first sends a `content_block_start` with a `server_tool_use` block, which marks a call to a tool that Anthropic runs. That block holds the `id` and `name` but no URL. The URL follows at the same `index` as an `input_json_delta`:

```sse
event: content_block_start
data: {"type": "content_block_start", "index": 1, "content_block": {"type": "server_tool_use", "id": "srvtoolu_xyz789", "name": "web_fetch"}}

event: content_block_delta
data: {"type": "content_block_delta", "index": 1, "delta": {"type": "input_json_delta", "partial_json": "{\"url\":\"https://example.com/article\"}"}}
```

Match the two events by `index` (here `1`). The `partial_json` value is a string containing JSON, which explains the escaped quotation marks around `url`.